**Redirect URI `http://127.0.0.1/gateway-sign-in/callback`**

`http://127.0.0.1/gateway-sign-in/callback` is the redirect URI that Claude Code needs in order to sign in with the browser instead of the Entra broker. Add it under **Mobile and desktop applications** in the Entra app registration whose client ID is on the **Connection** page. When **Redirect host** is `localhost`, add the `localhost` form of the address. If the portal refuses the address, add it in the app manifest as a redirect URI for a public client (mobile and desktop).